A general counsel at a small biotech counts back the notice period on a lab services agreement and lands on 2026-11-01. The date goes into the calendar, and nobody notices that it is a Sunday.

That is the error the renewal-tracker skill is built to catch. The skill, in the commercial-legal plugin of Anthropic's claude-for-legal GitHub repository, requires the cancel-by date in its renewal register to be the last business day on which notice is effective, rather than the calendar date. It states that a calendar date falling on a weekend is "the single most common way a renewal deadline gets missed."

A report printing `cancel_by: 2026-11-01` with no weekday and no warning is, in the skill's words, "a silently wrong effective deadline." The check happens once, at ingest, when the contract enters the register, and not later when the window has already moved.